An investment banking vice president plans to forward a valuation spreadsheet to a client, but when he opens it, the inputs, projections and summary all run together in one undivided field of cells. He cannot tell at a glance where one part ends and the next begins.

The dcf-model skill in Anthropic's financial-services repository addresses this formatting point directly. When Claude builds a discounted cash flow (DCF) model, it is told to add borders around all major sections. A model delivered without borders has no section delineation, its cells blend together, and it is hard to read and difficult to navigate. The skill describes such a model as looking amateur and not client-ready. Missing borders also appears in the skill's top five errors, where the remedy is professional section borders for a client-ready appearance.